New pages that reuse the styles and components a Framer site already has can be requested from a chat with Claude. Layout adjustments, copy updates and the management of CMS collections can be requested in the same way. The Claude marketplace listing on claude.com names these four tasks as capabilities of the Framer plugin.